**Full role ARN as `subject_prefix`**

`subject_prefix: "arn:aws:iam::<account>:role/<role-name>"`, written without a trailing `*`, pins a Claude API Workload Identity Federation (WIF) rule to one IAM role, so other roles in the AWS account do not match. Compare `arn:aws:iam::123456789012:role/*`, which matches every IAM role in that account. Under the wildcard form, any principal able to assume any matching role can obtain a federated Anthropic token.